**Following an agent's progress as it works**

An application built on Claude Managed Agents can watch what the agent writes, notice when it uses a tool, and see when the session goes idle or terminates. Each of these arrives as an event with its own `ev.type`: `agent.message` for text (the blocks sit in `content`), `agent.tool_use` for tool activity, `session.status_idle` and `session.status_terminated` for the session's state. In Python, these events come from iterating over the beta method `client.beta.sessions.events.stream`, called with the session ID.

```python
for ev in client.beta.sessions.events.stream(session_id):
    print(ev.type)
    if ev.type in ("session.status_idle", "session.status_terminated"):
        break
```